**Q: I just opened the protocol template that comes with Anthropic's clinical-trial-protocol skill. How is it laid out overall?**

The NIH/FDA clinical trial protocol template, stored at `assets/FDA-Clinical-Protocol-Template.md` in the clinical-trial-protocol skill of the anthropics/healthcare repository, places a Statement of Compliance ahead of 11 numbered sections. In order, they are 1 Protocol Summary, 2 Introduction, 3 Objectives and Endpoints, 4 Study Design, 5 Study Population, 6 Study Intervention, 7 Study Intervention Discontinuation and Participant Discontinuation/Withdrawal, 8 Study Assessments and Procedures, 9 Statistical Considerations, 10 Supporting Documentation and Operational Considerations, and 11 References. The template says it is important to incorporate every section in the same order. A section that does not apply to the trial stays in the protocol and is marked as not applicable.